Standing up a whole Kubernetes cluster just to let Claude reach a warehouse's pallet-lookup tools seems excessive to the sole developer at a tile distributor, who has one Linux server and already uses Docker Compose. A cluster isn't the only route. The MCP tunnel stack in Claude Enterprise has two deployment paths: Helm on Kubernetes, or Docker Compose on a Linux host. The distributor fits the second, and release 3.0.0 on December 15, 2026 was the first published release of the reference Docker Compose file and of Helm chart 3. Either setup includes testing a tool call, and the step of verifying the release before deploying is identical. To identify the release later, Docker Compose users read the image digests in the deployment directory's `.env` file, and `helm` users run `helm list -n mcp-tunnel`.